A data retention exemption status that isn't `active` on a Claude API user profile comes with no reason, so a vendor offering zero data retention (ZDR) checks four things in order. First, ask the end customer whether their application is in review, declined, or still approved. Second, ask whether they linked the profile to the organization Anthropic approved. Third, confirm that you meet every prerequisite, accepted the Platform Zero Data Retention terms, and set the access type to `application`. Fourth, if the customer is approved and the status still isn't `active`, ask your account team to have Anthropic check the profile.